An identifier that begins with E is not proof that an Enterprise Grid organization was disconnected from Claude in Slack, since some legacy Slack workspaces have E-prefixed team ids. Code that processes `slack_workspace_claim_revoked` activities from the Claude Compliance API (`GET /v1/compliance/activities`) should therefore branch on the `scope` field and ignore the prefix. A `scope` of `enterprise_grid` signals an Enterprise Grid org id, and a `scope` of `workspace` signals a Slack team id. Either kind of id arrives in the same field, `slack_team_id`.